**Q: Ballpark, how many turns does a typical Agent SDK request take?**

It depends on the task. In the Claude Agent SDK (TypeScript or Python), a turn is one pass through the agent loop, in which Claude produces output and the SDK runs any tool calls in it. A quick question such as "what files are here?" might take two or three turns: one or two that call the `Glob` tool, then one that responds with the results. A complex task such as "refactor the auth module and update the tests" can chain dozens of tool calls across many turns as Claude adjusts after each result.